**Q: On Canopy's Kanban board I assumed Space opens a card and Enter selects it. Did I get that right?**

You have them swapped. The Canopy build plan in Anthropic's archived `anthropics/riv2025-long-horizon-coding-agent-demo` repository assigns Enter to open issue detail and Space to select a card. The other board shortcuts are the arrow keys to navigate cards, M to assign to me, T to change type and P to change priority.

For the issue detail panel, the JIRA-like app's shortcuts reference lists Escape to close the panel, E to edit the summary, A to change assignee, L to change labels, C to add a comment, and Cmd+Enter to save and close.